When a Java program already has its Amazon Bedrock bearer token as a string, it can hand that string to Anthropic's Java SDK directly and skip the `AWS_BEARER_TOKEN_BEDROCK` environment variable. The token is paired with a region constant such as `Region.US_WEST_2`, which comes from `software.amazon.awssdk.regions.Region`. The method that takes the token is `apiKey`, found on `BedrockBackend.builder()`, and the finished backend goes into the client builder.

```java
AnthropicClient client = AnthropicOkHttpClient.builder()
    .backend(BedrockBackend.builder()
        .apiKey("your-bearer-token")
        .region(Region.US_WEST_2)
        .build())
    .build();
```